# Worked example: upgrading an instrumented service to `anthropic` Python SDK 1.x

Consider a Python application that calls the Claude API through the `anthropic` SDK, traces requests with OpenTelemetry's `HTTPXClientInstrumentor`, and stubs HTTP in its tests with `respx`. SDK 1.x moved from `httpx` to the fork `httpx2`, so the team must decide how to adapt.

**Choosing the approach.** The code is an application, and both its tracing and its mocking work by patching `httpx`. That profile favours `httpx2.alias_httpx()` over editing imports one module at a time. Sharing clients, transports or exception types between the SDK and other `httpx` code would be another reason for the same choice.

**Production.** A teammate proposes finding a `*-httpx2` instrumentation package. The team declines, since the fix is the alias call, and any such package name would first need verifying as a real, populated release. They put `import httpx2` and `httpx2.alias_httpx()` at the top of the entry point, before the instrumentation library or `httpx` is imported.

**Tests.** Under pytest the alias has to run before `respx` and the test modules load, so it becomes an early plugin:

```python
# tests/_alias_httpx.py
import httpx2

httpx2.alias_httpx()
```

The project's `pyproject.toml` already had `addopts = "-q"`. The team merges the new flag into it and does not overwrite the value:

```toml
[tool.pytest.ini_options]
addopts = "-q -p tests._alias_httpx"
pythonpath = ["."]
```

The same plugin serves `pytest-httpx`. Had the pytest settings lived in `tox.ini`, `setup.cfg` or `pytest.ini`, the equivalent entries there would have done the job.